**Direct requests with the Notion plugin for Claude Code**

The Notion plugin for Claude Code accepts direct requests to Claude as well as slash commands such as `/notion-search`. A user can ask Claude to search their Notion, to create documentation, or to set up task tracking. Claude can also be asked to document code changes in the team's knowledge base.